**Feature settings in the Zoom Cobrowse SDK**

The customer side of the Zoom Cobrowse SDK is pure JavaScript delivered through a CDN, so the customer installs nothing and needs no plugins or extensions. The features of a session are chosen by the developer in a settings object passed to `ZoomCobrowseSDK.init`. The get-started guide in the Zoom plugin (anthropics/knowledge-work-plugins) covers three of them.

*Annotation* refers to drawing tools, and each role has its own flag. Setting `allowAgentAnnotation: true` lets the agent draw, and `allowCustomerAnnotation: true` lets the customer draw.

*Data masking* hides sensitive fields from agents, who see asterisks in their place. It is controlled by `piiMask`. The guide's example uses the `custom_input` mask type with a list of CSS selectors and an HTML attribute.

*Remote assist* allows the agent to scroll the customer's page once it is enabled. With `enableCustomerConsent: true`, the customer must approve.

```javascript
const settings = {
  allowAgentAnnotation: true,      // Agent can draw
  allowCustomerAnnotation: true,   // Customer can draw
  piiMask: {
    maskType: 'custom_input',
    maskCssSelectors: '.sensitive-field, #ssn, #credit-card',
    maskHTMLAttributes: 'data-sensitive=true'
  },
  remoteAssist: {
    enable: true,
    enableCustomerConsent: true,   // Customer must approve
    remoteAssistTypes: ['scroll_page']
  }
};
```

The three settings address different aspects of the agent's experience: annotation determines who can draw, masking determines which fields the agent cannot read, and remote assist determines whether the agent can scroll the page.